Deleting the whole Secret and recreating it looks like the quickest way for a telescope retailer's engineer to swap out a placeholder password on Kubernetes. The placeholder is the sample server API key of self-hosted Claude Managed Agents, which must be replaced on the running release before upgrading from 0.17.0 or earlier.

That Secret, `cma-server-keys` (`cma-onprem-server` if your objects have the earlier names), also holds your encryption key. Change only the `CMA_SERVER__API_KEY` value.

Before the edit, stop clients and your own workers, then wait 1 minute longer than `sandbox.idleTimeout` so that sandboxes save their memory store files. By default the wait is 6 minutes, or 31 on 0.15.0 or earlier. Generate the key with `openssl rand -hex 32`.

Save the server logs, then restart: scale the server's Deployment to zero and, when its pods are gone, scale it back up.